Human views and machine checks leave different traces. When Anthropic's automated safety monitoring scans prompts and responses for misuse, the organization receives no access event for it. When one of Anthropic's approved reviewers views the organization's data, a record is made each time, as long as that access is covered. Coverage is not complete, since some data in an organization falls outside it. The feature is Access Transparency, and the record it produces is the `anthropic_access` event.